Rate limit information from the Claude API arrives in HTTP response headers. A C# developer reaches those headers by making the call through the Claude C# SDK's `WithRawResponse`, which hands back the HTTP response itself. One header to look up is `anthropic-ratelimit-requests-remaining`. It shares a prefix with the other rate limit headers, and the family is written `anthropic-ratelimit-*`.